Aisha has just joined a research lab whose Claude usage is paid through Anthropic Console on API billing. On her new laptop she needs Claude Code to sign in against that Console account so that her work is billed the way the lab expects.

A login flag handles it. Claude Code 2.1.79, released March 18, 2026, added `--console` to the `claude auth login` command for Anthropic Console (API billing) authentication. Aisha runs this in her terminal:

```bash
claude auth login --console
```

Since the flag first appeared in 2.1.79, an older installation won't have it. She can confirm which release is on the laptop with `claude --version` before trying the command.